**A 400 error after editing conversation history**

An account that is new on or after August 31, 2026, edits its `system` prompt partway through a Claude Fable 5.1 conversation, sends back an earlier thinking block, and gets a 400 error. Changing `tools` or rewriting a message that precedes the block has the same result. For Amazon Bedrock and Claude Models on Google Cloud (Google managed), the cutoff date is compared with when any Claude model was first used there. The error comes from the prefix check, which verifies that everything ahead of a replayed thinking block is unchanged.